Lena, an on-call engineer, was about to write a scheduled job to delete old sign-in rows from the database behind her company's Claude apps gateway, the service developers sign in to from Claude Code. She had seen short-lived entries appear in one table and assumed they would pile up.

The gateway already cleans them. That table is `kv`, which holds device grants for the sign-in device flow and rate-limit counters. Every row has its own time to live (TTL), and device grants have a TTL of 10 minutes. A loop that runs every 30 seconds expires `kv` rows past their TTL.

The spend tables follow a different schedule: an hourly sweep enforces their retention windows. An expired `kv` row is therefore picked up by the 30-second loop, while an out-of-window spend row waits for the next hourly sweep. Lena drops the job.